After copying a prompt meant for coding agents, a genealogy site noticed that its Claude Haiku 4.5 assistant seemed worse at reading archive pages. The assistant both searches records and fixes import scripts.

The prompt was Anthropic's Haiku coding block for the advisor tool (beta, tool type `advisor_20260301`), which lets an executor model consult a stronger advisor model mid-generation. The block hurts retrieval work: on an internal browse-comprehension benchmark (n = 1,266), a close variant cost roughly 4 percentage points of accuracy relative to the built-in default.

A workload mixing coding with substantial lookup or retrieval has two options. It can keep the standard suggested timing and advice blocks everywhere, or it can gate the swap on a workload-type signal the application already computes. In this Python sketch, all the names are the application's own:

```python
if job_type == "script_fix":
    advisor_prompt = HAIKU_CODING_BLOCK
else:
    advisor_prompt = TIMING_BLOCK + ADVICE_BLOCK
```